**Claude Code artifact error with a status other than 407 or 403**

*Question:* I know 407 means missing proxy credentials and 403 means the proxy won't tunnel to the artifact host. Claude Code just gave me `the proxy refused the connection to the artifact's content host (HTTP 502)`. What do I do with that one?

*Answer:* Look the status up in the proxy's logs. Any status besides 407 or 403, including `HTTP 502`, means the proxy didn't open the tunnel for a reason of its own, such as failing to reach the host. Claude Code had sent the proxy a `CONNECT` request for a tunnel to `*.frame.claudeusercontent.com`, the source of artifact content, and the number in the message is the proxy's answer to that request. The artifact host itself never replied.